# Who secures the sandbox in Claude Managed Agents

An agent on Claude Managed Agents (beta, header `managed-agents-2026-04-01`) runs its tools in a sandbox, and the location of that sandbox decides who has to secure it. In a cloud environment, Anthropic does. With a self-hosted sandbox, you do, and the job covers both isolation and hardening.

Self-hosting also changes which controls are in effect.

**Network limits.** The `limited` networking mode, which restricts a sandbox to a list of hosts, is a control for cloud environments. A team that hosts its own sandbox reproduces those limits in its own firewall. The firewall has a blind spot, however: it places no limit on the MCP servers that an agent declares. Those servers need a review of their own, as do any MCP servers that your application sets for a particular session.

**Web tools.** The `web_search` and `web_fetch` tools execute on Anthropic's servers, so a firewall around your sandbox cannot restrict them. Each tool's domain list is the control that does.

**Credentials.** Environment variable credentials, the vault secrets that sandbox code sees only as placeholders, cannot be used with a self-hosted sandbox.

Two properties stay the same whichever location you pick. The compliance coverage of Managed Agents is identical for cloud and self-hosted sandboxes, and so is the length of time that Managed Agents keeps session history.